**Q: With Anthropic's 3-statement-model skill, I assume it's fine to calculate subtotals in Python and paste the numbers in, as long as the projections are formulas?**

No. The 3-statement-model skill in anthropics/financial-services calls "formulas over hardcodes" non-negotiable, and subtotals are covered. Every projection cell, roll-forward, linkage and subtotal must be an Excel formula rather than a pre-computed value:

```python
ws["D15"] = "=D14*(1+Assumptions!$B$5)"   # required
ws["D15"] = 12500                         # not allowed
```

Hardcoded numbers belong in only two kinds of cell: historical actuals, and assumption drivers in the Assumptions tab. If Claude finds itself computing a value in Python and writing the result to a cell, the skill tells it to stop and write the formula instead.